**Q: I'm fairly new to Claude Desktop, and a colleague told me there's a "Transcript text size" option for making conversations easier to read. I've looked everywhere and can't find it. Where is it?**

Your colleague is remembering an older version. Claude Desktop v6.6395.0, released on 2026-11-17, removed the Transcript text size setting. From that release on, transcripts read at one size, so there's no option left to find. To make a transcript larger in Claude Desktop, use zoom instead.